A backend developer named Tomasz is writing a parser for his company's nightly project report and wants a strict two-value enum for the billing product. His first draft throws an exception on anything else.

That design will break. In the Claude API's Get Project Usage endpoint (`GET /v1/organizations/analytics/projects`, for Claude Enterprise organizations, using a key with the `read:analytics` scope), the `product` field on a row takes one of two values today: `claude_code`, or `chat_cowork_unified`, which stands for Chat and Cowork unified. The field is omitted when the product is not known, and more values may be added. Tomasz should map the two known strings, treat a missing or null `product` as unknown, and pass any unrecognized string through to an "other" bucket instead of failing the job.